Where does the address go when a Python program asks `claude-opus-5-6` to examine a webpage? It is written into the text of the user message, and the Messages API request lists a tool that can retrieve it:

```python
import anthropic

client = anthropic.Anthropic()
response = client.messages.create(
    model="claude-opus-5-6",
    max_tokens=4096,
    messages=[{"role": "user", "content": "Please analyze the content at https://example.com/article"}],
    tools=[{"type": "web_fetch_20250910", "name": "web_fetch", "max_uses": 5}],
)
print(response)
```

The tool entry carries no URL, only a type, a name and an optional per-turn cap of five. Its type, `web_fetch_20250910`, identifies the basic version of web fetch.